A university's staff directory stores each employee's Claude Enterprise (claude.ai) member ID next to their profile. When a profile opens, the page should show that person's current role, but the developer's code pages through every member until the ID turns up.

One request is enough when the ID is already known. In the Claude Enterprise Admin API, `GET /v1/organizations/users/{user_id}` returns a single member by ID. It requires an Enterprise Admin API key with the `read:members` scope, the permission that covers reading members.

The Python SDK exposes it as `retrieve`, reading the key from `ANTHROPIC_API_KEY`:

```python
client = anthropic.Anthropic()

user = client.organization.users.retrieve("user_01AbCdEfGhIjKlMnOpQrSt")

print(f"id: {user.id}")
print(f"email: {user.email}")
print(f"role: {user.role}")
```

The directory can display `user.role` directly on the profile.